**Computer use: screenshots and the messages cache**

The computer use tool on the Claude API interacts with prompt caching through its screenshots. Whether screenshots are present in the conversation affects the messages cache, the last level in the cache hierarchy of `tools`, `system` and `messages`. This matches the general caching rule for images: toggling images between present and absent invalidates the messages cache. That change is not among those that invalidate the earlier tools and system levels.